Writing a runbook for a chess-tutoring product, a site reliability engineer wants to know which storage refusals on-call staff can solve alone and which need escalation.

The entry covers Enterprise Frontier Safeguards (EFS, beta), for an Amazon S3 bucket refused under **Safety Case and Transcript storage** in the Claude Console when its roles don't have fixed names like `anthropic-efs-ingest`. The default action is to fix what the failed checks list and save the workspace again.

Escalate to the Anthropic account team in three cases:

* A single check failed, and it starts with "Another organization's External Storage".
* According to the message, the bucket can't store Cases and transcripts.
* According to the message, storage can't be attached for transcripts yet.

A bucket whose roles do have fixed names belongs in a separate entry, because it can't receive Transcripts and Safety Cases at all.